When a user needs a close, evidence-backed look at one government contracting (GovCon) record, one agency, one vendor, one program or one jurisdiction, the GovTribe plugin for Claude has a skill for that purpose. Broad market scans and proposal drafting fall outside it, and its description says not to use it for either. The skill is named `govtribe-deep-dive`.